The Claude for Legal gallery, Anthropic's collection of artifacts (interactive tools used in Claude) for legal work, includes nine access-to-justice artifacts. Five of them were built by nonprofit and public interest organizations that Anthropic supported with Claude credits. Those organizations are Zealous, Mobile Pathways, The Access Project, and Rising for Justice, the last of which built two.